# Design note: a Claude Code onboarding checklist for a mixed team

Our developers work on native Windows, in WSL, and on Alpine Linux. This note records what the checklist says for each group and why.

**Accounts come before installation.** The free claude.ai plan gives no access to Claude Code, so a new hire with only a free account would install the tool and be unable to use it. Each developer needs a Pro, Max, Ultra, Team, Enterprise, or Console account. The alternative is a third-party API provider such as Amazon Bedrock, Google Cloud's Agent Platform, or Microsoft Foundry.

**WSL users stay inside WSL.** The checklist tells them to open their WSL distribution and run the Linux installer, `curl -fsSL https://claude.ai/install.sh | bash`. They launch `claude` from that WSL terminal as well. PowerShell and CMD play no part in this route.

**Alpine users install prerequisites first.** On Alpine and other musl-based distributions, the install command needs `bash` and `curl`, and Claude Code needs `bash` or `zsh`. A default Alpine system has neither `bash` nor `curl`, and the installer stops with a `not found` error. The checklist therefore opens with:

```bash
apk add bash curl
```

**Native Windows users get a fallback for Git Bash.** Git Bash, provided by the optional Git for Windows, is what the Claude Code Bash tool uses there. For cases where Claude Code fails to locate it, the checklist includes a `settings.json` entry that states the path:

```json
{
  "env": {
    "CLAUDE_CODE_GIT_BASH_PATH": "C:\\Program Files\\Git\\bin\\bash.exe"
  }
}
```